**Measuring traffic-shape changes and limits on a Claude API workload**

Suppose a team wants to know what a limit would do to its Claude API application. The way to find out is to go through runs that were already recorded and count. A different team is considering a change that works on the shape of its traffic; for that kind of change, the evidence comes from the application's logs. In each case this is the cheapest measurement capable of showing the effect.